Dmitri heard about a sample desktop app in which Claude builds spreadsheets, and he has a free afternoon and a terminal open. He has Node.js 18+ installed and an Anthropic API key, and he needs the steps to get the window on screen.

The app is Anthropic's Excel Demo, an Electron application built on the Claude Agent SDK. He first clones the repository, enters the demo's folder and installs dependencies:

```bash
git clone https://github.com/anthropics/sdk-demos.git
cd sdk-demos/excel-demo
npm install
```

Next he configures the key, either by setting the `ANTHROPIC_API_KEY` environment variable or by waiting for the app to prompt him on first run. Then he launches it:

```bash
npm start
```

A Bun user would run `bun install` and `bun start` instead. The Excel Demo is for local development only and should not be deployed to production or used at scale.